The book-of-record question in the `/pre-meeting` skill of Anthropic's Claude for Financial Advisors plugin asks the advisor whether the custodian or the portfolio platform should supply the figures that both report. The skill tells Claude to say what each option gives and to recommend neither. It notes that a custodian's figures cover only the accounts it holds, so a household with accounts elsewhere gets partial totals from it. The read of custodian-only fields waits for the answer, then goes out in the same parallel pull as the read of the shared figures.